Tracking where creator and social content has the most impact on AI discovery is one task grouped under the heading "Amplify influential voices and channels." Discovering new areas for investment and managing partnerships are the other two. According to AirOps, marketers can do this work with a product it offers through the Claude Marketplace, the AirOps AI Marketing Platform.